**Network access for hosts of Claude Desktop SSH remote sessions**

Network access from the host of a Claude Desktop SSH remote session must cover your inference endpoint and, if you configured one, your OTLP collector. The Claude Code engine on the host also reports to Anthropic hosts unless you disabled telemetry, and these are the same Anthropic hosts that a local Code session reports to. You can block those Anthropic hosts without affecting the session.